The trail-recommendation feature of a hiking app calls Claude Models on Google Cloud (Anthropic managed). Its developer has a spare key sitting in AWS KMS from an older project and plans to reuse it so that stored data is encrypted with something the team holds.

Customer-managed encryption keys (CMEK) are the right feature: Anthropic encrypts certain data at rest with a key the customer creates and controls. The spare key is in the wrong service, though. Claude Models on Google Cloud (Anthropic managed) uses Google Cloud KMS keys, so the developer creates a key in the team's own Google Cloud KMS and follows the Google Cloud KMS setup.

Whoever performs the setup needs the Claude Admin role:

```text
roles/claude.admin
```

The organization must also be eligible and have CMEK turned on by contacting its Anthropic account team.